# Questions about managing custom Agent Skills without the beta header

These answers cover the Claude API's Skills API when requests omit `skills-2025-10-02`, with the behavior under that older beta header given for contrast.

**Must I wrap my upload in a folder named after the Skill?**
No. `SKILL.md`, the file that carries the Skill's `name` and description, may sit at the root of the upload. With the beta header, files had to be inside a top-level directory matching the Skill `name`. Both layouts end up with the same stored paths.

**Can two Skills share a label?**
Yes. The label is `display_name`, which is not unique and holds up to 255 characters. If you leave it out, it is derived from the `SKILL.md` `name`. The beta's `display_title` was capped at 64 characters and unique within a workspace.

**Why does comparing `source` to `"custom"` no longer match?**
The field became an object, for example `{"type": "custom"}`, so read `source.type`. Only beta responses use the plain strings `"custom"` and `"anthropic"`. In the current shape the example catalog value is `"anthropic_example"`.

**Where did `directory` go on version objects?**
It exists only in beta responses, where it always repeated the Skill `name`.

**What happens when I delete a Skill that still has versions?**
The Skill and all its versions are deleted together. Under the beta header the same call failed with a 400 error as long as a version remained.

**Why can't I delete the last version?**
Removing a Skill's only version returns a 400 error. Upload a replacement version first, or delete the whole Skill. The beta permitted that deletion and left a Skill with no versions.